**Troubleshooting: a 400 caused by the `Thinking` property in C#**

*Symptom.* A call to `client.Messages.Create` in the Anthropic C# SDK returns a 400, and the request sets `Thinking`, the `MessageCreateParams` property that configures Claude's reasoning before it answers. The cause depends on the value sent and on the model.

*The request sends `new ThinkingConfigEnabled { BudgetTokens = N }`.* This fixed token budget is removed on Fable 5/5.1/5.2, Mythos 5/5.1/5.2, Opus 4.7+ and Sonnet 5+, and those models answer it with a 400. Switch to `ThinkingConfigAdaptive`, the mode in which Claude chooses when and how much to think. Opus 4.6 and Sonnet 4.6 have the budget deprecated, so code for them should move to adaptive thinking too.

*The request sends `ThinkingConfigDisabled` to Claude Opus 5.6, Claude Sonnet 5.6 or Claude Opus 5.5.* Thinking cannot be turned off on these three models. The disabled setting is rejected at every effort level, and a thinking budget is rejected as well. Leave `Thinking` out, or send `ThinkingConfigAdaptive`, which is equivalent.

*The request sends `ThinkingConfigDisabled` to Claude Opus 5.* Check `OutputConfig.Effort`. This model accepts the disabled setting only when effort is `high` or lower, and combining it with `xhigh` or `max` produces the 400. Deleting the property clears the conflict but does not switch thinking off, because Claude Opus 5 runs adaptive thinking when `Thinking` is omitted. Opus 4.8 and Opus 4.7 differ: on them, omission meant no thinking.

*Where a budget is still correct.* Models older than Claude 4.6 turn thinking on with `ThinkingConfigEnabled`. For them, confirm that `BudgetTokens` is 1024 or more and smaller than `MaxTokens`.